**Question:** Shouldn't a span started mid-stream become a child of `anthropic.messages.create`? The request is still in flight, after all.

**Answer:** It doesn't work that way in the Anthropic SDK's OpenTelemetry tracing. Any span your code opens while it reads a stream ends up beside the SDK's span, at the same level, rather than beneath it. The two are siblings. If you want the request and your per-chunk work shown as one unit, give them a shared parent: start a span of your own before the streaming call and keep it open until the read loop is done. The SDK span and the spans from your loop are then grouped under that wrapper span.